A solo developer runs an invoicing tool as a local program and complains that the recommended way to ask users a question feels clumsier than one line that waits for the reply. He also hopes to host the tool online for a whole team someday.

Model Context Protocol (MCP) proposal SEP-2322, Multi Round-Trip Requests (created 2026-02-03, status Final), admits the point. Its model for elicitation, a server's request for user input, is less appealing than the `await` style, because the tool returns an incomplete response and picks up the answers from `inputResponses` on a later call.

Two benefits come in exchange. His server can go from a single-process stdio server to a multi-process remote server without major rewrites, and there is one recommended way to do elicitation. SEP-2322 records the accepted design, and the current MCP specification gives the authoritative requirements.